An assistant principal is encouraging her staff to complete AI Fluency for pK–12 Educators on Claude Academy, and a nervous first-year teacher asks whether one wrong answer on the last test means failing. It does not. The course's final Course Quiz is passed with a score of 80% or higher, so a perfect result is not required. The quiz has 8 questions and is listed at about 6 minutes. When the teacher reaches the 80% mark, a completion badge is added to the teacher's account, where it can be viewed and shared through a verifiable link.